**`CLAUDE_BYTE_STREAM_IDLE_TIMEOUT_MS`**

`CLAUDE_BYTE_STREAM_IDLE_TIMEOUT_MS` sets the timeout, in milliseconds, for Claude Code's byte-level streaming idle watchdog. When it is set, it takes precedence over `CLAUDE_STREAM_IDLE_TIMEOUT_MS` for that watchdog, and the event-level watchdog stays as it was. Claude Code clamps the value to a range of 10 seconds to 30 minutes. The example below chooses 10 minutes:

```bash
export CLAUDE_BYTE_STREAM_IDLE_TIMEOUT_MS="600000"
claude
```